`caller` is a field that Claude API responses include on a `tool_use` block to identify who invoked the tool. It is relevant to programmatic tool calling, where code in the code execution sandbox can call tools in addition to the model. For calls from the sandbox, the tag is fixed at `code_execution_20260120`. It doesn't track the tool version in the request, so declaring `code_execution_20260521` still produces response blocks tagged `code_execution_20260120`.